**Vendor replies come in mid-task. How do I hand them to Claude?**

*My app pipes each incoming vendor message into the conversation the moment it lands, as a bare `user` turn. The agent uses async tools on Claude Platform.*

Change two things. Have your code say where the text came from, for example that it is a message from an outside vendor, and don't send the text as a `user` message on its own.

The reason is that async calls may still be running when the message arrives. During that time Claude sometimes treats relayed text as a running call's result, even if real results only ever travel in `tool_result` blocks. If a payment or other risky step is pending, gate it in your code and don't depend on how Claude reads the vendor's words.